An astronomy app's "what's in the sky tonight" service runs on Kubernetes for weeks without a redeploy. A reviewer asks whether it will be stuck with the identity token that it read at startup, and suggests rebuilding the Claude API client every few minutes.

No rebuild is needed. With Workload Identity Federation, the Anthropic SDK exchanges the workload's identity-provider JWT for a short-lived Anthropic token, and it rereads the file named by `ANTHROPIC_IDENTITY_TOKEN_FILE` on every exchange. Rotated projected tokens are therefore picked up automatically. Kubernetes service-account tokens are an example, because they rotate well before their `exp`. With the federation environment variables injected, the Python client is built once, with no arguments:

```python
from anthropic import Anthropic

client = Anthropic()
```

One condition remains. JWTs with a `jti` claim are single-use by default, so the file must hold a new token before each refresh.